# How a gateway credential replaces a claude.ai subscription in Claude Code

An LLM gateway sits between Claude Code and the model provider and forwards requests to the provider. An organization can run a third-party gateway product, or it can run Claude apps gateway, the self-hosted gateway from Anthropic that offers SSO sign-in and OTLP telemetry. This passage concerns a gateway product that the organization already operates.

Two separate questions decide how such a session behaves: where requests go, and which credential they carry.

The destination is set by `ANTHROPIC_BASE_URL`. This variable points Claude Code at the gateway.

The credential is a different matter. A developer may have a claude.ai subscription login saved on the machine, and may also hold a gateway credential issued by the organization. As long as a gateway credential variable or `apiKeyHelper` is active, Claude Code puts that credential on its requests instead of the subscription login. Those requests are not subject to the subscription's usage limits.

Activating the gateway credential does not remove the claude.ai login. Claude Code leaves the saved login in place on the machine and omits it from the requests that carry the gateway credential. A developer who has both can therefore still have a saved subscription login while none of the gateway-credential traffic uses it.

The replacement depends on a credential. A base URL alone, with neither a gateway credential nor company sign-in, changes the route but leaves a saved claude.ai login as the credential in use.